# Giving a Claude Managed Agents session a GitHub repository to read

A session is one run of an existing agent inside an environment. In the TypeScript SDK it is created with `client.beta.sessions.create`, a method in the beta namespace. The call points to the agent and the environment, and it can also carry a `title`, which names the session, and a `resources` array, which attaches material for the agent to work on.

A GitHub repository is one such resource. Its entry has the type `github_repository`, the repository `url`, the `mount_path` where the code appears, an `authorization_token`, and a `checkout` object that selects a branch.

```typescript
// client, agent and environment were created earlier, during setup
const session = await client.beta.sessions.create({
  agent: { type: "agent", id: agent.id, version: agent.version },
  environment_id: environment.id,
  async_tools: { type: "enabled" },
  title: "Code review session",
  resources: [
    {
      type: "github_repository",
      url: "https://github.com/owner/repo",
      mount_path: "/workspace/repo",
      authorization_token: process.env.GITHUB_TOKEN,
      checkout: { type: "branch", name: "main" },
    },
  ],
});
```

The request to the agent travels separately, as an event. `client.beta.sessions.events.send` takes the session ID and an `events` array, and a `user.message` event holds its text in a `content` array of blocks.

Order matters at this point. The event stream carries only what happens after it has opened, so a program that sends first and subscribes second can miss the earliest events. The stream-first pattern avoids the gap by opening the stream and then sending:

```typescript
const stream = await client.beta.sessions.events.stream(session.id);

await client.beta.sessions.events.send(session.id, {
  events: [
    {
      type: "user.message",
      content: [{ type: "text", text: "Review the auth module" }],
    },
  ],
});

for await (const event of stream) {
  console.log(event.type);
}
```